**Validation failure conditions in SEP-2243**

SEP-2243, the Model Context Protocol (MCP) proposal created 2026-02-04 that mirrors JSON-RPC fields into HTTP headers on the Streamable HTTP transport, names four ways header validation can fail:

- A required standard header, such as `Mcp-Method` or `Mcp-Name`, is missing.
- A header value differs from the value in the request body.
- A Base64-encoded value cannot be decoded.
- A header value contains invalid characters.

The proposal has Final status and is kept as a historical record; the current MCP specification is the authority.